`anthropic.BetaAdvisorTool20260301Param` declares the beta advisor tool in the Claude API's Go SDK. It is wrapped in a `BetaToolUnionParam` under `OfAdvisorTool20260301`, and its `Model` field names the advisor. The request's top-level `Model` names the executor, and the advisor must be >= the executor. These fields belong to `anthropic.BetaMessageNewParams`:

```go
Model: "claude-sonnet-5-6", // executor
Tools: []anthropic.BetaToolUnionParam{
    {OfAdvisorTool20260301: &anthropic.BetaAdvisorTool20260301Param{
        Model: "claude-opus-5-6", // advisor
    }},
},
```